**Where to change a Claude Agent SDK agent's behavior**

Pre-approving tools, choosing a permission mode and writing a system prompt are different customizations, but the Claude Agent SDK keeps them in a single place. Each one is a field on the same options object, so you combine them by setting several fields together. In TypeScript, that object is the `options` value handed to `query`:

```typescript
import { query } from "@anthropic-ai/claude-agent-sdk";

for await (const message of query({
  prompt: "Add type hints to all functions in utils.py",
  options: {
    allowedTools: ["Read", "Glob"],
    permissionMode: "acceptEdits",
    systemPrompt: "You are a senior Python developer. Always follow PEP 8 style guidelines."
  }
})) {
  console.log(message);
}
```

Python code builds the equivalent object with `ClaudeAgentOptions(...)`.